`exitHandler`, `commonHandler` and `support_handoff` are the three names for which an Android app embedding Zoom Virtual Agent in a WebView registers a JavaScript bridge, according to the `virtual-agent/android` skill in the partner-built Zoom plugin for Claude. The skill pairs this step with one of its hard guardrails, which reads: "Initialize handlers before expecting JS callbacks."